Someone who wants to search, create, autofill or export Canva designs while working in Claude can do so through a connector listed in the Claude marketplace on claude.com. The entry is named Canva, and these four actions on designs make up its short summary. Its tool list includes names such as search-designs, generate-design and export-design.